**How does the lead agent get both spawning tools and messaging tools in the Cookbook's async subagents example?**

It receives both lists when it starts. In the dynamic spawn pattern of the Claude Cookbook recipe "Async multi-agent orchestration" (published June 8, 2026, Anthropic Python SDK with asyncio), the lead is launched through the recipe's `run_agent` function. `SUBAGENT_TOOLS` holds the lifecycle tools `create_subagents`, `get_status` and `kill_subagents`. `BASE_TOOLS` holds the messaging tools every agent gets, and the lead uses them to hear back from helpers. The `hub` is the shared message hub with one inbox per agent.

```python
return await run_agent(
    hub,
    "lead",
    system="You are the lead.",
    first_user_turn="Spawn three helper agents. ...",  # abbreviated
    tools=[*SUBAGENT_TOOLS, *BASE_TOOLS],
    extra_dispatch={
        "create_subagents": _create,
        "get_status": _status,
        "kill_subagents": _kill,
    },
)
```